A landscaper has only January through March on his books and wonders how three months can be turned into a full-year income figure, given that his busy stretch comes in summer.

The tax-season-organizer skill in Anthropic's Small Business plugin shows one method in its quarterly estimate example. It begins with year-to-date net ordinary income, meaning gross income minus operating expenses on the QuickBooks profit and loss statement. For the example's sole proprietor, USD 48,000 less USD 12,500 gives USD 35,500. It then multiplies that first-quarter profit by 4:

```
Annualized net profit:      USD 35,500 × 4 = USD 142,000  ← rough annualization
```

The example calls this a rough annualization, and its assumptions list warns: "Annualization: Q1 × 4 — income may be seasonal". That warning describes the landscaper's case, and the list is marked for review with an accountant.